The `span.` prefix identifies five event types in Claude Managed Agents (beta). All are observability markers that wrap activity for timing and usage tracking:

- `span.model_request_start`
- `span.model_request_end`
- `span.outcome_evaluation_start`
- `span.outcome_evaluation_ongoing`
- `span.outcome_evaluation_end`

The first two concern a model inference call. The last three concern the evaluation of an outcome, which is something defined for the agent to work toward.